**Getting an interrupted subagent's task finished**

To complete work that a Claude Code subagent abandoned after an API failure, deal with the cause before trying again. If the cause is a usage limit, use the usage-limit remedies; if it is a server error, use the server-error remedies. After that error is gone, you can have Claude run the task again or resume the stopped subagent. The cause is printed after the colon in the message `Agent terminated early due to an API error`, available from v2.1.199.